For an agent in the Claude Console to be attached to an Anthropic MCP tunnel, the tunnel needs a registered CA certificate and the session has to be opened in the workspace that the tunnel belongs to. If there is no active certificate, or the session is in a different workspace, the tunnel does not show up in the agent's **+ MCP Server** picker, as the mcp-tunnels plugin's troubleshooting table notes.